A grid of words that young students point to and read needs big, centered type, and the `k12-lesson-plan-creation` skill in anthropics/k12-teacher-skills provides it with `display: "large"` on a table in its `lesson.json` file. Content with labeled columns, like a misconceptions chart, scaffolds or data for students to analyze, goes in a `table` or `data_table` block that has `headers`. Terms paired with definitions, or labels paired with values for reference, go in a `table` block with the `headers` field left out.

```json
{"type": "table", "rows": [["…", "…"], ["…", "…"]]}
```